**Scheduled task runs are encrypted with our key on Claude Enterprise, so I figured their output must be searchable like chats. Wrong?**

Wrong for runs in the cloud. Encryption and indexing are two different things. For scheduled tasks in the unified Claude experience, which brings chat and Cowork together, your customer-managed encryption key (CMEK) encrypts each task's name, its instructions, and the content of its runs.

Search treats a cloud run of a scheduled task as a Cowork session in the cloud, and those sessions aren't indexed. You can match a run by its title, but a phrase that appears only in the run's content won't bring it up.